**My tool calls an external weather API. Will the Anthropic SDK show that outbound request in the trace too?**

It appears if you have HTTP client instrumentation installed. The Claude Python SDK's OpenTelemetry tracing (beta) creates a span for your function when the tool runner, `client.beta.messages.tool_runner()`, executes it. With HTTP client instrumentation in place, a call made inside that function gets a span of its own, nested under the tool's span:

```
anthropic.messages.tool_runner
    anthropic.messages.create
    anthropic.custom_tool_use get_weather
        (span for your HTTP call)
    anthropic.messages.create
```

Comparing the two durations tells you how much of the tool's time went to the external service.